**If my MCP server starts returning `ttlMs`, will old clients choke on the unknown field?**

Older clients will simply ignore it. SEP-2549 ("TTL for List Results", a Model Context Protocol proposal created 2026-04-09) introduced `ttlMs` to tell clients how many milliseconds a result from methods like `prompts/list` stays fresh. It explains that existing clients that don't understand the field skip it, because MCP result objects permit additional properties. The `Result` base type includes this index signature:

```ts
[key: string]: unknown
```

An extra property such as `ttlMs` therefore fits the result shape those clients already accept. The SEP has Final status and preserves the design as accepted, so consult the current MCP specification for authoritative requirements.